# Placeholders and categories in Anthropic's product-management plugin

The product-management plugin in Anthropic's GitHub repository `anthropics/knowledge-work-plugins` is primarily designed for Cowork, Anthropic's agentic desktop application, though it also works in Claude Code. Its files refer to outside tools through a placeholder of the form `~~category`, which stands for whatever tool the user connects in that category. When a plugin file says `~~project tracker`, that might mean Linear, Asana, Jira, or any other tracker with an MCP server, the connector through which a tool is attached to the plugin.

The plugin's CONNECTORS.md file calls this design **tool-agnostic**. Workflows are described in terms of categories, such as project tracker, design or product analytics, rather than specific products. The `.mcp.json` file pre-configures specific MCP servers, but any MCP server in the category works.

Ten categories are defined for this plugin, each with a matching placeholder:

- calendar, `~~calendar`
- chat, `~~chat`
- competitive intelligence, `~~competitive intelligence`
- design, `~~design`
- email, `~~email`
- knowledge base, `~~knowledge base`
- meeting transcription, `~~meeting transcription`
- product analytics, `~~product analytics`
- project tracker, `~~project tracker`
- user feedback, `~~user feedback`

Every category has two lists: included servers and other options. The project tracker category shows the difference well, since it has the longest list of included servers. The plugin comes with servers for Linear, Asana, monday.com, ClickUp and Atlassian (Jira/Confluence). Shortcut and Basecamp appear as other options. They are named as trackers that fit the category, though they are not among the included servers.